**Q: I'm new to this. Before we design an agent, we have to learn how the job is done today, but nobody seems to have it documented. What makes that stage go quickly?**

Anthropic's forward deployed engineering (FDE) team calls this stage discovery, and says your situation is typical: in most enterprises the knowledge isn't written down, or is often out of date, and it sits with time-constrained people. Discovery therefore has to use their time well. The team finds it moves fastest with five things: well-defined standard operating procedures (SOPs), clearly articulated edge cases, one business DRI (the person who settles conflicting information), subject matter experts (SMEs) with dedicated review time, and recordings of the discovery sessions for Claude to analyze.